Devon, a site reliability engineer, copied the description from an older GitHub pull request into his new one to save typing. Now Claude won't touch the new pull request, although it works on everything else that he opens.

PR Steward, the Claude Code feature that works on GitHub pull requests, doesn't start when the description contains this marker:

```
<!-- claude-pr-steward-disable -->
```

Devon should open the description for editing and search the text for that line, which may have come along with the copied text. The fix has two steps, in order. First he removes the marker from the description. Then he starts PR Steward by posting a comment:

```
@claude steward
```

On github.com, that command must be a new top-level comment that starts with the command, posted from an account with write access.